**Rebuilding history: which role holds the search results?**

*I'm replaying a saved conversation to the Claude Messages API. Since the assistant "did the searching", I put the `search_result` blocks in the assistant turn. The request was rejected. What did I get wrong?*

The role. Search result blocks are permitted only in user messages, and an assistant message that contains them is rejected. Two placements are valid: directly in a user message's content, or nested inside a `tool_result`, which itself belongs to a user message. For a search that Claude started, keep the `tool_use` block, its request to run your tool, in the assistant turn. Then put the `search_result` blocks in the `tool_result` of the following user message, with a `tool_use_id` that matches the call's `id`.